Two graph databases sit in a university lab. One was set up on Ultipa Cloud for a student project, and the other is an Ultipa GQLDB installation that the lab's systems administrator runs on the department's own machine. Before adding anything to Claude, he wants to know whether he would need a separate tool for each, or whether the one he runs himself is left out.

The Ultipa plugin in the Claude marketplace covers both cases. It is a Model Context Protocol (MCP) server, which offers Claude a set of named tools to call. Its listing states that it is a server "for Ultipa Cloud and any self-managed Ultipa GQLDB instance." So the hosted database and the department's self-managed one both fall within what the same Ultipa MCP server is built for.